**Q: I'm a first-year teacher trying Anthropic's `k12-lesson-plan-creation` skill for math. Am I right that "Learning goal" covers what kids should already know, and not only today's objective?**

Yes. The math guidance for that skill puts three things under "Learning goal". The first is the Big Idea, an enduring understanding stated in one sentence. The second is the SWBAT, the "students will be able to" objective. The third is the Prerequisite, which is the part you are thinking of: it gives the prior standard by its code, followed by one plain sentence on what students can already do and how today's lesson builds on it. The prior standard appears by code there and is not quoted in full.